`claude-3-5-haiku-latest` is an alias for `claude-3-5-haiku-20241022`, the ID of the retired Claude Haiku 3.5. Both strings, along with Claude Haiku 3's `claude-3-haiku-20240307`, get the same replacement in a migration to Claude Haiku 5.5:

```json
{
  "model": "claude-haiku-5-5",
  "max_tokens": 16000,
  "messages": [{ "role": "user", "content": "..." }]
}
```

On Claude Models on Google Cloud (Google managed), the old ID is written `claude-3-5-haiku@20241022`, and it also becomes `claude-haiku-5-5`. Amazon Bedrock code should use the Claude Haiku 5.5 ID for that platform.